**How many ways does the Common Room plugin have of learning what my company does, and in what order?**

There are five, listed in the my-company-context.md reference of the Common Room plugin in Anthropic's knowledge-work-plugins repository. In order, Claude is told to:

1. Fetch Common Room's `Me` object.
2. Look up the user's company in Common Room.
3. Search the web, if Common Room's data is sparse or looks stale.
4. Check the session context, meaning what the user has already said in the current conversation.
5. Ask the user once.

Asking the user directly comes last and applies only when the first four have not supplied the company context.